**Prompt review: asking Claude for a tracker from a connected Gmail inbox**

The draft under review:

```
Find important emails about my conference and make a spreadsheet.
```

**Comment 1: the search is too vague.** "Important" does not tell Claude which messages count. A phrase like "emails from speakers about their session needs" works better, because added context about what matters improves how well Claude filters for relevance.

**Comment 2: no fields are named.** A tracker prompt should state both what to pull from the inbox and what to create. List the details, such as name, company, topic and A/V needs.

**Comment 3: the spreadsheet is unspecified.** Claude can be asked for professional elements, including frozen headers, sortable columns, color-coded cells, clear sections and working formulas. The visual style is open to direction too, down to typography and color.

**Comment 4: say how totals should behave.** A hardcoded total is a static number that does not change when rows do. If Claude delivers one, a follow-up can ask it to rebuild that part with dynamic formulas such as `=COUNTIF()` and `=SUMIF()`, so counts recalculate when speakers are added or session types are updated.

The revised prompt:

```
Search my Gmail for speaker confirmations for my conference. Extract name and
company, confirmed session topic, time preference if mentioned, A/V needs,
travel arrangements, and whether they've sent a bio and headshot. Build a
tracker with clear sections, color-coded cells, frozen headers, sortable
columns and working formulas. Make it look like a boutique design studio
created it, with refined typography and color.
```